**Filtering user profiles by enforcement status in Java**

Listing beta user profiles by enforcement status became possible in the Anthropic Java SDK on 2026-12-07, when the profiles themselves gained `enforcement_status` and `enforcement_actions`. Eligibility lists could be listed, retrieved and downloaded from that date, through methods that came with typed errors. The fields `programs` and `policy_attestations` were part of the same update, which was version 3.18.0 of anthropic-sdk-java.